Analysts at a market research firm complained about clicking approve dozens of times on a harmless search tool, so their administrator set it to `"allow"` in the `toolPolicy` of its `managedMcpServers` entry in Claude Desktop on 3P (third-party). `toolPolicy` sets the approval state for each tool of a managed MCP server. The analysts' tasks went quiet, but a developer on the team reported that prompts still appeared.

Both results are correct. In tasks, `"allow"` runs the tool with no approval prompt. In local Code sessions and in Code sessions on an SSH host, `"allow"` doesn't pre-approve the tool, so the developer can still see a prompt for it. The administrator should note one more exception for tasks: some irreversible actions of a built-in server need an `"allow"` under the tool's exact name.